**`key_types[]` query parameter (List API Keys, Claude API)**

`key_types[]` is an optional array query parameter of the Claude API's List API Keys endpoint, `GET /v1/organizations/api_keys`. It filters the returned keys by type of API key. Each element is an `APIKeyType`, one of four values: `"legacy_admin"`, `"legacy_workspace"`, `"service_account"` or `"user"`. The square brackets are part of the parameter's name. Admin API keys are listed only if you ask for them, so a request that does not ask for them returns none.